A platform engineer at a freight logistics company inherits a Kubernetes cluster that connects Claude to the company's shipment-tracking tools. Nobody left notes, and she wants to know which generation of the software she is looking at before she touches it.

The software is an MCP tunnel in Claude Enterprise, and the Helm chart name is one clue. The research preview's Helm chart 2 is named `mcp-tunnel`. That string is also the default install name in the current Helm commands, so she should check the chart itself and not only the install name.

The tunnel's page under **Organization settings > Tunnels** settles it. The banner "This is a beta tunnel" means Helm chart 2 (or earlier) or the research preview's Docker Compose file. Such a tunnel can't be upgraded in place. She sets up a new one named `mcp-tunnel-3` and leaves the old `mcp-tunnel` chart unchanged.